An online coding school gives each tutoring session a sandbox of its own. The developer has written a function that checks a student's exercise against the school's internal grading service, and she is unsure where the program that serves this function should run.

Her setup is the sandbox-per-session pattern of self-hosted sandboxes in Claude Managed Agents (beta), and the grading function is a custom tool: the agent emits `agent.custom_tool_use` and her code answers with `user.custom_tool_result`. In this pattern, the SDK worker goes inside the sandbox. It has to be the SDK worker, `EnvironmentWorker` from the Python, TypeScript or Go SDK, because the other prebuilt option, the `ant` CLI worker, has no way to register a custom tool implementation. Running there, the grading tool can reach whatever internal services, credentials and network egress she configured for the sandbox.